Prompt caching's 1-hour cache duration stopped requiring a beta header on August 13, 2025. A beta header is the request header used to enable a Claude API feature that is in beta. Until that date, the one-hour duration depended on such a header; afterward, requests could use the 1-hour cache duration without sending one.